No connection between Claude and Function, the lab testing service, exists until the user makes an explicit choice to turn on the Function Health integration. A user who wants to know how Anthropic collects, uses, and protects their information after enabling it can find that described in Anthropic's Consumer Health Data Privacy Policy.